**How to phrase a recurring request to Claude**

According to Anthropic's Claude product overview page, tasks can be handed to Claude on a schedule or on the go, steered from anywhere and edited before they go out, and connectors are available for tools already in use. The page's illustrative demos, shown running on "Opus High," give models for wording such requests.

1. **State when the task repeats.** One demo begins "After each of my meetings this week," and another begins "Every Monday." The demos mark these recurring tasks "Now standing": "after every meeting this week" and "Mondays before stand-up."

2. **Name where the inputs are.** The Monday request asks for last week's web, ad and channel numbers from Amplitude and BigQuery.

3. **Give a rule.** The Monday report compares against the week before and flags anything that moved more than 10%. The meeting request asks for owners to be reminded two days before the next meeting if their item is still open.

4. **Say where the result goes.** In "Keep up with meetings all day," the product-team use case, Claude reads each transcript, collects action items and owners into one list, posts it in Slack, and follows up on open items ahead of the next meeting on Google Calendar. The Monday task ends in a seven-slide PowerPoint deck for the user to review.

The same habits appear in requests that carry no recurring marker. In the feedback demos, Claude reads Slack and Gmail, groups customer or survey feedback into themes with counts, and writes a digest or readout in Microsoft Word. In a marketing demo, it opens brand guidelines in Google Drive and delivers three 4:5 social posts as one proof sheet.